**What the new Code tab brought to third-party deployments**

Amara, a firmware engineer, switches between a folder on her laptop and two lab machines over SSH, and she keeps a note with the paths and host names to re-enter each morning. Her employer uses a third-party (3P) deployment of Claude Desktop.

Version v3.1623.0 (2026-10-20) brought the new Code tab to those deployments. Its New session page offers saved environments, which there are folders and SSH hosts, so Amara can pick one instead of retyping it. The release also added the session rail (a column of cards beside the conversation), sidebar grouping by environment, and the pickers under the message box.

Four things remained unavailable in third-party deployments at that release: Anthropic-hosted cloud environments, Remote Control, voice input, and worktrees for extra folders.